A screenplay feedback tool for Mac has one handler for Apple's error type, and its developer assumed that every Claude failure lands there. Then a very long script fails and skips the handler.

Claude for Foundation Models, the beta Swift package that runs Claude through Apple's Foundation Models framework on the OS 27 betas, translates only some Claude API errors into `LanguageModelError`:

- `.rateLimited`: HTTP 429 (rate limit) and HTTP 529 (overloaded).
- `.timeout`: a request past the configured timeout.
- `.contextSizeExceeded`: HTTP 413 (over the API's size limit), or an invalid request whose message contains the word `context`.

The usual error for a prompt that's too long is not among them. It arrives as a type that the package doesn't make public, so it needs a general `catch`:

```swift
do {
  let response = try await session.respond(to: prompt)
  print(response.content)
} catch let error as LanguageModelError {
  // Mapped cases
} catch {
  print(error.localizedDescription)
}
```